**The `mount_path` field on a memory-store resource**

`mount_path` reports the exact sandbox directory where a memory store is mounted in a Claude Managed Agents session. Memory stores, in beta, are collections of text documents that persist across sessions. The field is returned on the session's memory-store resource, spelled `mountPath` in Java and PHP and `MountPath` in C# and Go. Read the location from this field rather than constructing it yourself from the store's name. On Amazon Bedrock, stores are reached through service-run memory tools and not through a mounted directory.